**Summarizing old turns yourself with preserved thinking**

An application that writes its own summary or trims older turns changes the history in front of the `thinking` blocks it retains. The Claude API leaves two ways to handle that: strip the kept turns' thinking, or let the API drop it by sending the `thinking-binding-controls-2026-08-01` beta and this setting (other `thinking` fields omitted):

```json
{"thinking": {"block_binding": {"prefix_mismatch_behavior": "drop_block"}}}
```

Keep-tail and background schemes cannot be made append-only on the client unless on-demand compaction is used, which is the `compact-2026-09-04` beta.